**The commit-push-pr command in the Claude Code repository**

Claude Code is Anthropic's agentic coding tool that works from the terminal and handles git workflows through natural language commands. Its GitHub repository, anthropics/claude-code, includes a command file at `.claude/commands/commit-push-pr.md`. The file opens with frontmatter, a block of settings between two lines of dashes, and its `description` field reads "Commit, push, and open a PR". The rest of the file is Markdown text addressed to Claude.

Before any instruction, the file supplies a "Context" section that reports the state of the repository. Each line holds a shell command written as an exclamation mark followed by the command in backticks:

```
- Current git status: !`git status`
- Current git diff (staged and unstaged changes): !`git diff HEAD`
- Current branch: !`git branch --show-current`
```

These three lines cover the status of the working tree, the full set of changes whether staged or not, and the name of the branch that is checked out.

A second section, headed "Your task", begins with the words "Based on the above changes" and then lists the work. Claude is to create a new branch if the current one is main, make a single commit with an appropriate message, push the branch to origin, and open a pull request with `gh pr create`. The branch step is the only conditional one: it applies when the current branch is main, which is the information that the third context line reports. The commit step asks for one commit, not several.